# Troubleshooting: `Argument list too long` from the Python Claude Agent SDK

**Symptom.** On Linux, a Python program built on `claude-agent-sdk` fails with `Argument list too long`. The failure happens at process spawn, before any API request goes out.

**When it happens.** The program passes its own system prompt as a string, and that string is large. Passing a string is the normal way to replace the default system prompt completely with your own instructions:

```python
from claude_agent_sdk import ClaudeAgentOptions

options = ClaudeAgentOptions(system_prompt=custom_prompt)
```

The TypeScript equivalent of that replacement is `options: { systemPrompt: customPrompt }`.

**Cause.** The Python SDK runs the Claude Code CLI as a subprocess and delivers a string system prompt to it as one command-line argument. Operating systems cap argument length, and a prompt beyond the cap prevents the subprocess from starting.

**Fix.** Save the prompt to a file and give the SDK the path. This form of `system_prompt` is called `SystemPromptFile`:

```python
import asyncio

from claude_agent_sdk import query, ClaudeAgentOptions, AssistantMessage


async def main():
    async for message in query(
        prompt="Create a data processing pipeline",
        options=ClaudeAgentOptions(
            system_prompt={"type": "file", "path": "prompts/python-specialist.md"},
        ),
    ):
        if isinstance(message, AssistantMessage):
            print(message.content)


asyncio.run(main())
```

**Prevention.** Use the file form for any large custom prompt in Python instead of a string. The quoted error text is the Linux message, so do not rely on seeing the same wording on other platforms. Either way the prompt is a custom one, which means you remain responsible for any tool guidance and safety instructions that your agent needs.